Once a Go service has its own Model Context Protocol (MCP) session open, it still has to reshape what the server returns for the Claude API. A resource meant for a message becomes a content block through `mcp.ResourceToBlock(resource)`, and one meant for upload becomes a file object through `mcp.ResourceToFile(resource)`. A prompt message is converted by `mcp.ToMessage(message)`. Tools for the tool runner, created with `client.Beta.Messages.NewToolRunner()`, come from `mcp.NewBetaTools(tools, session)`. These client-side helpers, built on the MCP Go SDK, arrive with the Anthropic Go SDK's `mcp` subpackage:

```bash
go get github.com/anthropics/anthropic-sdk-go/v2/mcp
```